**An eligible account, but the script still runs at normal speed**

Jonas writes a small command-line tool that drafts release summaries. His account has what fast mode requires, yet the tool's runs never use it. When he prints the result message he sees `fast_mode_disabled_reason: "sdk_opt_in_required"`.

In the TypeScript Agent SDK, `fast_mode_disabled_reason` on `SDKResultMessage` (Claude Code v2.1.219 or later) names the check that blocked fast mode. This particular code means the session hasn't opted in. There are two ways to opt in: pass `fastMode: true` in the `settings` option, or pass it through `applyFlagSettings()`. The first looks like this:

```typescript
import { query } from "@anthropic-ai/claude-agent-sdk";

for await (const message of query({
  prompt: "Draft the release summary",
  options: { settings: { fastMode: true } },
})) {
  if (message.type === "result") {
    console.log(message.fast_mode_state, message.fast_mode_disabled_reason);
  }
}
```

Printing both fields afterwards shows Jonas the new state and any other check that blocks fast mode.